**Worked example: one Binder Gauntlet GPU step on Kubernetes**

A researcher wants to run Binder Gauntlet, the binder design plugin from the anthropics/life-sciences repository, by its Route B, where GPU steps become cluster batch jobs. Her laptop has no GPU. That is no obstacle, because Claude Code can run on any machine that has `kubectl` and a kubeconfig context for the cluster.

Before starting, she opens `TOOLS.md`, the file that tells Claude how to call the tools, and fills in its "Where the GPU work runs" section. It takes the context, the namespace, the image, the GPU resource name, the node selector and tolerations, the storage class and a short run id.

A small utility pod mounts the shared work volume and sleeps. It gives file copies and short commands somewhere to land, and `workspace.example.yaml` shows the shape of the pod and of the volume. The step then proceeds as follows:

1. The session puts the small input files onto the volume with `kubectl cp` against the utility pod.
2. It copies `gpu-job.example.yaml`, the template for a single step, and fills in the name, command and resources.
3. It applies the manifest and waits, either with `kubectl wait` or by polling `kubectl get job`.
4. When the Job ends, it saves the output of `kubectl logs` under `jobs/` in her working folder and reads the result.
5. Short CPU work, such as listing a folder or running a scoring script over confidence files, runs in the utility pod through `kubectl exec`.
6. Small outputs come back with `kubectl cp`.

The next GPU step starts from a fresh copy of `gpu-job.example.yaml`.